Between two afternoon meetings, a computer science student named Kofi has about twenty minutes free. He is partway through the Claude Academy course "Model Context Protocol: Advanced Topics", has just finished the lesson called "Roots", and wants to know whether the next step fits into the gap.

That next step is "Roots walkthrough", lesson 6 of the course's 11 lessons, and Claude Academy lists it at 15 minutes. The listed time fits within Kofi's break. The lesson is the last one in the "Core MCP features" section, where MCP stands for Model Context Protocol. After it, the course continues with "JSON message types", the opening lesson of the "Transports and communication" section. Finishing "Roots walkthrough" leaves Kofi six lessons into the eleven, at the boundary between two sections.